# Choosing how to install Claude Code

Claude Code can be installed in several ways, which differ mainly in platform and in who takes care of updates.

**You want updates handled for you.** Choose the native install. It is the recommended method, and native installations update automatically in the background to the latest version.

**You manage software with Homebrew.** There are two casks (Homebrew packages) to pick from:

- `claude-code` follows the stable release channel. It typically trails by about a week and leaves out releases with major regressions. Install it with `brew install --cask claude-code`.
- `claude-code@latest` follows the latest channel and receives each new version as soon as it ships.

Neither cask updates on its own. To receive new features and security fixes, run `brew upgrade claude-code` or `brew upgrade claude-code@latest`, whichever matches the cask you installed.

**You use WinGet on Windows.** Install with `winget install Anthropic.ClaudeCode`. This route is also manual: run `winget upgrade Anthropic.ClaudeCode` periodically for the latest features and security fixes.

**You prefer a Linux package manager.** Claude Code is also installable with apt, dnf or apk on Debian, Fedora, RHEL and Alpine.

**You do not want a terminal.** The Desktop app gives a graphical way to use Claude Code and is available for macOS, Windows and Linux.

| Method | Updates |
| - | - |
| Native install | Automatic, in the background |
| Homebrew | Manual, with `brew upgrade` |
| WinGet | Manual, with `winget upgrade` |